**Timeline: signing keys during an issuer problem in the Claude Tag gateway sample**

The Claude Tag Custom Gateway sample (anthropics/claude-tag-wif-gateway-sample) verifies tokens with signing keys fetched from each token issuer. The sequence below assumes the sample's key age limit of one hour, held in `MAX_KEY_AGE_SECONDS` in `gateway/constants.py`.

**Last successful fetch.** The gateway retrieves keys from the key-set URL named in the issuer's discovery document. That URL may point to any HTTPS host and is not pinned to the issuer's own host, a known limitation that the sample deliberately accepts. The age limit counts from this fetch.

**Within the hour.** If the issuer empties its published key set now, the change does not take effect at once. Keys fetched earlier go on verifying tokens until they reach the limit, which is a second accepted limitation.

**After the hour.** The old keys are no longer trusted. That issuer's tokens get 503 until a fetch succeeds, so an outage cannot leave a withdrawn key accepted indefinitely. Where the issuer emptied its key set, the 503 responses continue until it publishes a usable key.

**After a long idle period.** Only an arriving request triggers a fetch. When the gateway has been idle for longer than the limit, its next request causes a refetch, and the answer is 503 if that refetch fails.

Changing the limit moves the boundary between the second and third stages. With a shorter value, a withdrawn key stays accepted for less time while the issuer is unreachable. With a longer value, the gateway keeps answering through a longer outage.